# Code review: a `multiagent` migration that drops settings

**Change under review.** Two Claude Managed Agents (beta) agents on the Claude API use the `coordinator` type. Agent A has one listed subagent and an advisor (a model that the primary thread consults for guidance). Agent B has only an advisor. The pull request sends both agents this update:

```json
{"multiagent": {"type": "multiagent_20261001"}}
```

**Comment 1: data loss.** An update that moves an agent off `coordinator` overwrites the entire `multiagent` block, and anything missing falls back to its default. Here `subagents.predefined_agents` becomes empty, so Agent A loses its subagent, and both advisors end up disabled. Omitted settings are preserved only in later updates, after the agent has the new type.

**Comment 2: new abilities.** The defaults for `workflows` and `subagents.inline_agents` are enabled. As written, both agents could start workflow runs and define their own subagents. Anything meant to stay off needs `{"type": "disabled"}` in this update.

**Fix for Agent A.** Send everything at once, with the agent entry in its existing form:

```json
{
  "multiagent": {
    "type": "multiagent_20261001",
    "subagents": {
      "type": "enabled",
      "predefined_agents": [
        { "type": "agent", "id": "agent_01J8XkN5uT3vHpLqRfWdY2" }
      ],
      "inline_agents": { "type": "disabled" }
    },
    "workflows": { "type": "disabled" },
    "advisor": { "type": "enabled", "model": "claude-opus-5-6" }
  }
}
```

**Fix for Agent B.** Don't reuse A's body with the list removed. Disabling `subagents.inline_agents` while listing no agents returns a 400 error. Turn delegation off as a whole:

```json
{
  "multiagent": {
    "type": "multiagent_20261001",
    "subagents": { "type": "disabled" },
    "workflows": { "type": "disabled" },
    "advisor": { "type": "enabled", "model": "claude-opus-5-6" }
  }
}
```